**Q: I noticed an `auto_raise` field on our spend limits. Am I right that only Claude Enterprise per-user limits ever have something in it?**

Yes. `auto_raise` is a read-only attribute of the Anthropic Terraform resource `anthropic_beta_spend_limit`, and only a Claude Enterprise member's per-user limit can carry one. It describes an automatic raise on the limit and is `null` when there is none. A raise is set when the member's spend-limit increase request is approved automatically. It is temporary: the raise has an `expires_at` time, and Anthropic reverts the limit some time after that moment. Because the attribute is read-only, you can inspect the raise through Terraform but you do not configure it there.